After a safety classifier refuses a turn, a team may want a second model to handle the request without building that step into the application that talks to the session. Teams that self-host Claude Managed Agents have an option for this, because their server can request a fallback model for them. The feature is called Model fallback, and it is tied to self-hosted Claude Managed Agents specifically.